# Credentials for PagerDuty in the pagerduty-api skill

The pagerduty plugin in Anthropic's claude-tag-plugins repository includes a skill named pagerduty-api, and that skill's endpoint reference describes two different ways a call to PagerDuty proves that it is allowed. One relies on tokens, and the other relies on a key placed inside the request body.

## Tokens

According to the reference, what a token can do depends on its type. A read-only account token cannot mutate anything, so it is limited to reading. A user token inherits the role of the user it belongs to. The reference illustrates this with a Limited User, who can only see what their teams own. An OAuth-scoped token has its scopes specified at creation, with `incidents.read` and `schedules.read` given as examples. The reference adds that OAuth user tokens are sent as `Authorization: Bearer <token>` instead of `Token token=`.

## Routing keys

The PagerDuty Events API v2 works differently. Its base URL is `https://events.pagerduty.com`, and requests to it carry no `Authorization` header. Authentication comes from the `routing_key` field in the request body. In a `/v2/enqueue` body, that field holds the integration key, which is 32 hexadecimal characters long. Next to it sits `event_action`, which tells PagerDuty what to do with the alert and takes one of three values: `trigger`, `acknowledge` or `resolve`.

```json
{
  "routing_key": "<32-hex-char integration key>",
  "event_action": "resolve",
  "dedup_key": "<unique per incident — events with the same key group>"
}
```

In this request, the first field is the credential and the second field names the operation.